**Does `forceLoginMethod` cover more than the terminal?**

*I administer Claude Code for an Enterprise organization. My notes say `forceLoginMethod` only governs terminal logins, so VS Code and SDK users can sign in another way. Still accurate?*

Your notes describe the older behavior. Claude Code 2.1.212 (July 17, 2026) changed Enterprise `forceLoginMethod` so that it was enforced beyond the terminal. The release extended enforcement to four more login paths:

- the VS Code extension
- the SDK
- `setup-token`
- `install-github-app`

Terminal logins stayed covered as well. On 2.1.212 or later, someone who signs in through any of these paths is held to the login method you force. The change concerned the Enterprise setting, and `claude --version` shows which version a machine has installed.